# Annotated walkthrough: from AWS profile to cached token in Claude Desktop on 3P

Claude Desktop on 3P (the third-party inference deployment) can reach Amazon Bedrock through a named AWS profile on devices with AWS CLI v2. This config file defines one that uses IAM Identity Center, and `inferenceBedrockProfile` is set to `claude-desktop`:

```ini
[profile claude-desktop]
sso_session = corp
sso_account_id = 123456789012
sso_role_name = ClaudeDesktopAccess
region = us-west-2

[sso-session corp]
sso_start_url = https://d-xxxxxxxxxx.awsapps.com/start
sso_region = us-east-1
sso_registration_scopes = sso:account:access
```

The file has two blocks. The profile block holds the account ID, the role name and the region `us-west-2`, and its `sso_session = corp` line matches the name of the second block. The session block holds the start URL, the SSO region `us-east-1` and the scope `sso:account:access`.

**The token's life cycle.** Whenever the token can be refreshed silently, the app does it with no prompt. When the cached token is missing or expired, the app asks the user to sign in and runs this command itself:

```
aws sso login --profile claude-desktop
```

A browser window opens for sign-in, and the token lands under `~/.aws/sso/cache/`. The app and the CLI share that cache, so running the command in a terminal works as well.

**Finding the binary.** Running the command requires locating the AWS CLI. The app searches the `PATH` of its launch environment, the `PATH` of the user's login shell, and standard install locations, for example `/usr/local/bin` and `/opt/homebrew/bin` on macOS. `inferenceBedrockAwsCliPath` takes the absolute path of the executable. Use it when a fleet installs the CLI elsewhere, or when every device should run one specific binary.